**`while response.stop_reason == "tool_use":` in the Anthropic Python SDK**

This condition drives a hand-written agentic loop for Claude API tool use. Each pass runs the requested tool, adds the result to `messages`, and calls `client.messages.create` again. Any other `stop_reason` value ends the loop. In this Python version for `claude-opus-5-6`, `client` is an `anthropic.Anthropic()` instance, `tools` holds the tool definitions, `response` is the first reply, and `run_tool` is your function that executes a tool.

```python
while response.stop_reason == "tool_use":
    tool_use = next(block for block in response.content if block.type == "tool_use")
    result = run_tool(tool_use.name, tool_use.input)
    messages.append({"role": "assistant", "content": response.content})
    messages.append(
        {
            "role": "user",
            "content": [
                {
                    "type": "tool_result",
                    "tool_use_id": tool_use.id,
                    "content": json.dumps(result),
                }
            ],
        }
    )
    response = client.messages.create(
        model="claude-opus-5-6",
        max_tokens=1024,
        tools=tools,
        tool_choice={"type": "auto", "disable_parallel_tool_use": True},
        messages=messages,
    )
```